**Agent network traffic versus endpoint requests**

Network activity inside the Claude Managed Agents runtime isn't subject to a Claude Platform organization's list of trusted addresses, and the agents themselves aren't either. What gets checked is the request your systems send to the Memory stores, Vaults, Environments, Sessions, or Agents endpoint, whether it uses a Workload Identity Federation token or an API key. Keep that boundary in mind when relying on the IP allowlist (beta) with managed agents.